A contractor setting up agent infrastructure for two clients, one on Google Cloud and one on AWS, needs each cluster's control-plane address and does not have either written down.

The address belongs in `egress.clusterCIDRs`, the setting of the `cma-sandboxes` Helm chart that keeps self-hosted Claude Managed Agents sandboxes away from the cluster's API endpoint under the default `egress.mode: publicInternet`. On GKE, this command prints the address itself:

```sh
gcloud container clusters describe CLUSTER --format 'value(endpoint)'
```

On EKS the equivalent command prints a URL rather than an address:

```sh
aws eks describe-cluster --name CLUSTER --query cluster.endpoint
```

The contractor resolves that URL's host name and lists every address it resolves to, not just the first. The endpoint is entered as a `/32`, such as `203.0.113.10/32`, before the first session runs.